Different join failures in the Zoom Video SDK for Web need different recoveries. A signature problem calls for regenerating the signature and retrying, a session problem for showing "Waiting for host..." and polling, and a permission problem for guiding the user to enable permissions. To tell them apart, code catches what `client.join(topic, signature, userName, password)` throws and calls `error.reason?.includes()` with `'signature'`, `'Session'` or `'Permission'`. This pattern is the Zoom plugin's example error handler from its video-sdk/web skill.

```javascript
try {
  await client.join(topic, signature, userName, password);
} catch (error) {
  if (error.reason?.includes('Session')) {
    // Show "Waiting for host..." and poll
  }
}
```